To shorten long runs, the developer of a patent prior-art search tool turned down how hard Claude Opus 5.6 reasons. What the product needs is careful analysis of each patent with less total work per search.

Two settings in `output_config` address different things. Effort tunes depth, meaning how deeply Claude reasons about each step. A task budget tunes breadth, meaning how much total work Claude does across the agentic loop. They are complementary, so the tool can use both, shown here in Python:

```python
output_config = {
    "effort": "high",
    "task_budget": {"type": "tokens", "total": 100000},
}
```

Task budgets are advisory and in beta on the Messages API, with a supported model and `betas=["task-budgets-2026-03-13"]`. Thinking tokens count against the budget. On Claude Opus 5.6, adaptive thinking, in which the model determines when and how much to think, therefore scales down as the budget depletes.